**Usage and Cost Analytics API and untraced requests**

The Usage and Cost Analytics API counts Claude API requests even when they have no OpenTelemetry spans, typically within 4 hours. It therefore covers requests that spans miss, whether through best-effort delivery or because a caller turned off the sampled flag in `traceparent`. Group by `api_key_id` to track the usage of each Developer API key, for example to spot a leaked key.